A second-year student, a year away from bar prep and used to long essay exams, asks what a multiple-choice question on the traditional exam looks like before trying any.

The `bar-prep-questions` skill in the law-student plugin of Anthropic's claude-for-legal repository describes the classic format of the MBE (Multistate Bar Examination), the multiple-choice portion of the traditional UBE. Each question has three parts: a fact pattern, a call of the question that states what is being asked, and four answer choices, exactly one of which is correct.

Claude writes questions in this shape for students on the traditional UBE. After each answer it shows the correct choice and why the other three are wrong. Students sitting the NextGen Bar Exam get NextGen-style questions instead, since that exam replaces the MBE.